**What is Rillet? I saw the name on Claude Marketplace and don't know it.**

Rillet is an agentic ERP powered by Claude, and it has a listing on Claude Marketplace. ERP stands for enterprise resource planning, the category of software in which a company keeps its financial records and runs its accounting. The word "agentic" signals that AI agents do work inside the system together with people. Rillet's listing sums the product up in one line, calling it "the agentic ERP built for humans and AI agents to run finance together." On the listing, the product carries the labels "Agentic ERP" and "Powered by Claude."